Clicking **Check** for the sixth time changes nothing: the domain of a garden-planning chatbot still shows **Not proven**, although the TXT record is visible in the DNS provider's panel. The developer has a train to catch and fears that closing the window will invalidate the value he pasted.

His chatbot is a Linked billing app, the Claude Platform OAuth beta feature that bills Claude API requests to a customer's linked organization. **Not proven** at this point means the DNS change hasn't taken effect, which can take up to 48 hours.

He can safely close the dialog box and return later. If he was publishing, he starts publishing again. If he was editing a live app, he repeats the same edit. The Claude Console hands back the identical record until it expires, 30 days after it was first displayed, so the DNS entry needs no rework.